# Troubleshooting keyboard editing in Claude Docs

These fixes cover four surprises when working in Claude Docs by keyboard. Mac keys come first, with Windows keys in parentheses.

**An image disappeared when I typed.** Arrowing onto an image, video, or chart selects it as one object, and typing in that state replaces it. Press Cmd+Z (Ctrl+Z) to restore it. To use the object's buttons instead, press Cmd+F6 (Ctrl+F6) while it's selected, and Escape to return to the text.

**Return does nothing on a mention.** A mention that points to a doc tab (one of a doc's tabs) or to another doc doesn't open with Return alone. Select it with the arrow keys and press Option+Return (Alt+Enter). The exception is a doc you can only view, where Return opens a mention reached with Tab.

**Ctrl+Alt+M won't open the comment at my cursor.** Check first that the cursor is inside the commented text and that nothing is selected. Cmd+Option+M (Ctrl+Alt+M) should then move focus to the comment, and Escape puts the cursor back. When several comments share the same words, repeat the shortcut from the text to open the next. On some Windows keyboard layouts, such as German, Russian, and Greek, Ctrl+Alt+M still adds a comment to selected text but doesn't open an existing one at the cursor. Reach it from the comments beside the text instead.

**The table's cell menu is missing items.** In the Shift+F10 menu (Fn+Shift+F10 on a Mac laptop), "Merge cells" requires more than one selected cell. "Sort column ascending" and "Sort column descending" require at least two rows under the header row and no cells merged across rows. They sort by the cursor's column.